A warehouse systems analyst wants Claude, working in Slack, to look up and update stock levels in an inventory service that requires a key.

Create Bundle Credential in the Claude Tag beta organization API sets this up. A Bundle is a set of grants attached to Slack channels or workspaces, and this endpoint adds a credential to it:

```
POST /v1/organizations/claude_tag/bundles/{bundle_id}/credentials
```

Once it is added, sessions that use the Bundle can reach the credential's hosts and paths with any HTTP method, which covers writes as well as reads. Claude Tag adds the credential to those requests itself.

One limit applies in an Anthropic-hosted environment: there the credential does not apply to Claude's fetch tool, nor to API requests and Git operations on GitHub. If her organization runs in that kind of environment, requests made through the fetch tool will not carry the inventory key.